**Which tools does the Ninout connector give Claude for creating things in a form? I'd like the exact names.**

The Ninout connector, the official Claude connector for the platform behind Ask One, CREATIVE SURVEY, and Fan Fan Fan, lists these tools for creating and adding form elements:

```
create_survey
create_question
add_answer_item
create_sub_item
create_logic
create_collector
create_complete_action
create_variable
create_questionnaire_variable
create_lookup
create_ai_lookup
create_service_integration
```

Eleven of these twelve names begin with `create_`. The exception is `add_answer_item`, which uses `add_`. Note that `create_variable` and `create_questionnaire_variable` are two separate tools, as are `create_lookup` and `create_ai_lookup`. The connector requires an account for one of the three services and a contract for the Ninout MCP option.